`claude_artifact_created` is the compliance activity type, with the object name `ClaudeArtifactCreated`, that records the creation of a Claude artifact. The Claude API returns it from `GET /v1/compliance/activities`. Its `claude_artifact_id` string holds the tagged ID of the artifact that was created. This excerpt shows those two fields and leaves out the others, such as `actor`:

```json
{
  "type": "claude_artifact_created",
  "claude_artifact_id": "claude_artifact_01HX..."
}
```